New prompts and responses that don't get saved in the browser are expected behavior in the Claude Console Playground when the workspace is encrypted with the organization's own key. Two options are switched off there for the same reason, namely **Share** and **History**. All three changes come from customer-managed encryption keys, known as CMEK on Claude Platform.